A warning, a temporary ban or permanent removal from project participation may follow a conduct violation in Anthropic's K-12 teacher skills project. The outcome is determined by the project maintainers, who are themselves exposed to those three consequences if they fail to follow or enforce the rules. These terms come from the "Enforcement" part of CODE_OF_CONDUCT.md, the Code of Conduct in the GitHub repository anthropics/k12-teacher-skills.